The billed count in `usage.output_tokens` covers more than a reader sees in a Claude API response that uses thinking, Claude's reasoning before an answer. It contains the full thinking, however little of it the response shows, and it contains progress updates at their full length. Progress updates are not part of `usage.output_tokens_details.thinking_tokens`, which counts only the thinking share. The visible text therefore won't match `output_tokens`.